**Q: I run sales operations and my team is in SpotDraft all day. A colleague told me the SpotDraft plugin for Claude is really just for lawyers. Is that right?**

No, the intended audience is wider than lawyers. The SpotDraft listing in the Claude marketplace says the plugin is "Built for legal, sales, and ops teams who live in SpotDraft daily and want contract context without leaving their workflow." Sales and ops teams are named alongside legal. The listing describes these users in two ways: they use SpotDraft every day, and they want information about their contracts without stepping out of the workflow they are already in. A sales operations team that works in SpotDraft daily matches that description.